Kofi manages a team of three sales representatives at a logistics company. They already have several email series running, and new prospects arrive each week. He wants to put those prospects into the right series without anyone being added by accident, and he wants to see which series actually gets answers.

The Apollo.io connector for Claude addresses both needs. In Apollo, a multi-step email series is called a sequence. The connector's Claude marketplace listing says it adds contacts to existing sequences with the user's confirmation, so Kofi confirms before a contact joins one. The listing also says it tracks sent emails, opens, and replies by sequence, which lets him compare one sequence with another. Related tools in the listing include `apollo_search_sequences` and `apollo_add_contacts_to_sequence`.